**Enterprise Frontier Safeguards, S3 buckets and Claude Opus 5.6**

Enterprise Frontier Safeguards on Amazon Bedrock offers a route to zero data retention: if you are eligible for it, your own use of Claude Opus 5.6 can qualify, with no Amazon S3 bucket required. Get confirmation from AWS that zero data retention is on for the account before depending on it. Where a bucket is already connected, ask AWS whether this model's data goes to it. The Cyber Verification Program sets requirements of its own.